Two colleagues share an agent design: Sam writes the Python version for batch jobs, and Noor writes the TypeScript version for a desktop tool. Both want the agent's file edits to be reversible, and Noor notices that Sam's option name uses Python's underscores.

They need file checkpointing in the Claude Agent SDK, which makes the SDK back up files before the Write, Edit, or NotebookEdit tools modify them. The switch is spelled differently in each language. Python sets it on `ClaudeAgentOptions`:

```python
options = ClaudeAgentOptions(enable_file_checkpointing=True)
```

TypeScript sets it in the options object passed to `query()`:

```typescript
const opts = { enableFileCheckpointing: true };
```

Either form tracks file changes for rewinding. To get the restore points, which are the UUIDs of prompts that start a turn, both also need the `replay-user-messages` extra argument.